**Connecting Remote Control without typing `/remote-control`**

To have Remote Control connect on its own at the start of every interactive Claude Code session, turn on **Enable Remote Control for all sessions** in `/config`, or put this in a settings file such as your user settings:

```json
{
  "remoteControlAtStartup": true
}
```

Placement matters, since project and local files can't switch auto-connect on. A value of `false` leaves the connection waiting until you run `/remote-control`, and no value at all means the auto-connect default decides. The Boolean key behind the `/config` row is `remoteControlAtStartup`.